**Could S3 Inventory from some unrelated bucket dump its reports into our EFS bucket?**

The policy grants nothing for that. On a customer-held bucket for Enterprise Frontier Safeguards (EFS) on Claude Platform, the statement `S3DeliversInventoryReports` allows the service `s3.amazonaws.com` one action, `s3:PutObject`, on `inventory/*` and `safeguards-data/inventory/*`, under these conditions:

```hcl
Condition = {
  StringEquals = {
    "aws:SourceAccount" = local.account_id
    "s3:x-amz-acl"      = "bucket-owner-full-control"
  }
  ArnLike = { "aws:SourceArn" = local.bucket_arn }
}
```

`local.account_id` is the bucket's AWS account and `local.bucket_arn` is the bucket itself, so another bucket fails the `aws:SourceArn` test even within your account. Once delivered, the reports are read by the `maintenance` role, one of the IAM roles that Anthropic assumes, with `s3:GetObject`.